**Q: How does Zapier think about letting Claude work on its own, without a person driving each step?**

Reid Robinson, Zapier's Lead Product Manager of AI, described the company's approach as asking one question: "What would you do if you could run Claude in your sleep?"

According to Anthropic's Claude Enterprise case study, that mindset led Zapier to build sophisticated agent-based workflows, meaning workflows in which Claude operates autonomously across multiple systems. These workflows handle everything from content generation to customer research. The case study frames this as a transformation that extends beyond individual productivity to Zapier's capabilities as an organization, and it reports more than 800 AI agents deployed internally.